**A 10-hour forecast workflow cut to under 30 minutes**

Under 30 minutes is what a recurring weekly finance workload of about 10 hours shrank to once its assembly work was automated in Claude. The work consisted of forecast slides, commentary and validation. By the account of the person who automated it, the finance team now concentrates on "finding the insight and driving the decision." That person is Ash Gupta, the Advantage Solutions Director of Financial Planning and Analysis.